**The `allowedEgressHosts` and Web Fetch marks in Claude Desktop**

Two marks can appear in the record that Claude Desktop saves from the last response of a bootstrap server, the organization's endpoint for per-user configuration. The first says that `allowedEgressHosts` limits hosts. With it, the app treats the list as empty for previews in Code sessions until it applies a response, unless the device's own configuration sets that key. The second says that the organization's own MCP (Model Context Protocol) server handles Web Fetch. With it, Web Fetch is off until the app applies a response, unless the device's own configuration sets `managedMcpServers`.